**Q: So I got the ElevenLabs and Claude voice assistant talking, which is great, but now and then there's a little click or a dropout in the voice. Why does that happen?**

Occasional brief pops, clicks or dropouts in the ElevenLabs <> Claude cookbook's voice assistant script come from its audio format. The script uses MP3, which is required for the ElevenLabs free tier. When MP3 data is streamed in real-time chunks, FFmpeg, which decodes the audio, occasionally receives incomplete frames that it cannot decode.

The cookbook names three typical moments: the start of streaming, when the first chunk may be too small; brief network delays; and the end of audio generation, when the final chunk may be partial.